**Getting corporate on-prem clients to a gateway's `run.app` URL**

For a machine on a corporate on-prem network to connect to a Claude Gateway running on Cloud Run with internal ingress, the name `*.run.app` must resolve to an internal IP in the VPC, and traffic must have a route to that IP. Name resolution comes from a Cloud DNS private zone for `run.app`. The route runs over Cloud VPN or Interconnect. The IP that both point at belongs to a Private Service Connect endpoint for Google APIs, an internal VIP inside the VPC. All three pieces are needed.